A Rust program that should send Claude requests through a Google Cloud project, to the API that Anthropic operates, adds the `anthropic` crate with one feature switched on: `cargo add anthropic --features google-cloud`. A single expression then constructs the client:

```rust
let claude = anthropic::platforms::google_cloud::Client::from_env()?;
```

The type being built is `Client` in `anthropic::platforms::google_cloud`, the beta Rust client for Claude Models on Google Cloud (Anthropic managed).